**Q: I just pushed our policy for Code in Claude Desktop on 3P. How can I tell it took effect? If there's no warning, am I done?**

Test it on a device that runs Claude Desktop 5.1231.0 or later, and start a new Code session there. Look for this message:

```
Your organization's policy isn't fully applied on this computer
```

If the session shows it, follow up on the policy status on that device. One thing to check is whether the session has Claude Code's own managed settings, because Claude Code then ignores Claude Desktop's managed policy by default.

The absence of a warning isn't proof. Even with no message, Claude Code can still leave out part of your Claude Desktop on third-party (3P) policy.